**Fields versus comment: where the two parts of a Security posture attestation diverge**

Anthropic applies some storage rules equally to both parts of a Security posture attestation and other rules to only one part. An attestation records an organization's standing on a security control. Its fields hold items such as the control, value, and dates. Its comment comes from a question that the Security posture page in claude.ai can ask during attesting: the written answer is saved with the attestation.

| Situation | What happens to the fields | What happens to the comment |
| --- | --- | --- |
| End date arrives, or the attestation ends automatically | Stay stored | Stays stored |
| Custom conversation retention period passes | Stay stored | Stays stored |
| New attestation on the same control, unless the save is refused | Replaced | Kept, replaced, or deleted |
| Customer-managed encryption keys (CMEK) | Stored without your key's encryption | Stored with your key's encryption |
| HIPAA-ready Enterprise plan | Stored | Usually cannot be saved; stored if it was saved |

In the first two rows, the parts behave alike, and the passage of time removes neither one.

The last three rows show the differences. A new attestation that saves has a single result for the fields and three possible results for the comment. CMEK reaches only the comment, with a further limit: your key might not take effect as soon as you set it up, and a comment saved before it does remains under Anthropic's key. A HIPAA-ready Enterprise plan usually prevents comments from being saved, while the fields are stored as under the other settings.